No more than 80% of pre-tax income (EBT) may be offset by net operating losses (NOL) for post-2017, a test named the NOL Utilization Cap. Three related tests require that the Ending NOL Balance is never below 0 (NOL Non-Negative), that Beginning NOL in Year 1 is 0 for a new business (NOL Starting Balance), and that NOL rises only when EBT is negative, since losses generate it (NOL Accumulation). Together they form the NOL checks in the formula reference of Anthropic's 3-statement-model skill in anthropics/financial-services.